Only three abilities are needed for a wiki fact-checker on `claude-haiku-5-5`: open a page, read its text, take a screenshot. Its developer is writing a long row of stub methods that answer "not supported" for everything else.

Those stubs can go. In the SDK browser toolset (beta, Python and TypeScript), a member, meaning a browser action, that a `BetaAbstractBrowserToolset20260801` subclass leaves unimplemented is sent to the API as disabled. Should Claude call it regardless, the SDK answers with an error and the run carries on.

Overriding `execute`, for example to add logging around calls, changes this. The SDK then counts every member as implemented and offers Claude each one that's on by default. The unsupported ones have to be turned off through `configs`, whose entries look like this:

```python
configs={"navigate": {"enabled": False}}
```